**`claude auth login` on a long-lived CI host**

`claude auth login` signs Claude Code in with a claude.ai account and stores an OAuth token on the machine. For a CI script that tests a self-hosted environment, a public beta feature on Team and Enterprise plans, run it once, interactively, on the long-lived host that executes the script. Sign in with a dedicated user account for automation. The login isn't permanent: its refresh-token grant is capped at 30 days, so the command has to be repeated periodically.

```bash
claude auth login
```